Translators at an agency use a subtitle editor in two ways: paid client jobs, which the agency funds, and a glossary helper that the editor's maker gives away. Every translator has a personal user profile, and the agency has a profile linked through Linked billing (beta, Claude API), which lets your app charge requests to a customer's Claude organization.

Choose the profile ID by payer. An agency-paid request carries the agency's profile ID, as in this Python SDK call to Claude Opus 5.6:

```python
client = anthropic.Anthropic()

message = client.beta.messages.create(
    model="claude-opus-5-6",
    max_tokens=1024,
    messages=[{"role": "user", "content": "Translate this subtitle"}],
    betas=["user-profiles-billing-2026-10-01"],
    user_profile_id=agency_profile_id,
    billing_policy={"type": "billing_policy", "bill_to": "user_profile"},
)
```

A glossary request that you fund can keep the translator's own profile ID, with `billing_policy` omitted or `bill_to` set to `"self"`. If Anthropic has limited your organization to billing customers, those self-paid requests are refused with `linked_billing_required`.